A sponsored Specification Enhancement Proposal (SEP) is how any contributor to the Model Context Protocol (MCP) can propose a change to a specification feature's lifecycle. Three kinds of proposal are open to every contributor: deprecating a feature, extending its deprecation timeline, and restoring it to Active. The SEP must have a sponsor. Proposing is separate from approving, which belongs to the Core Maintainers, subject to Lead Maintainer veto.